A quality engineer who says "the customer wants a corrective action report" or asks "why did this happen" does not have to name a skill in Claude for Manufacturing, since the plugin's README says that describing the need is enough. The same holds for "investigate this nonconformance," "write the 8D" (the eight-section corrective action report), "root cause" and "CAPA" (corrective and preventive action). All six requests are the stated cues for the skill named root-cause-capa.